**Hi, fairly new here. I'd like my app to support signing in with Claude, and my company's organization is on Claude Platform on AWS. Can I create the app there?**

Not there. Signing in with Claude, which is in beta, is unavailable on Claude Platform on AWS. To support it, create your app in an organization on the first-party Claude API instead.

A related limit matters for how you call the platform: Claude Platform on AWS doesn't support OAuth authentication. Requests authenticate in one of two ways, with SigV4 signing or with an API key, and AWS provides that authentication layer. Any code that assumes OAuth needs to switch to one of those two methods.